**Three uses of the Jotform connector**

Jotform's listing in the Claude marketplace sorts the connector's uses into three groups. The first is creating forms with natural language, for example "Create a language proficiency quiz with 20 multiple-choice questions and automatic scoring." The second is editing existing forms. The third is reviewing and analyzing submissions, for example "Summarize the latest customer feedback responses and identify the most common feature requests."